**Architecture decision record: reconciling per-member spend limits**

**Context.** Our Claude Enterprise organization keeps its intended per-member spend limits in a version-controlled file. A reconciler, written with the Python SDK, applies that file through the Spend Limits API.

**Decision 1: write without checking for an existing override.** `POST /v1/organizations/spend_limits` is an upsert on the pair `(scope, period)`. Sending a limit for a user and period that already have one replaces the old value rather than creating a duplicate, so the reconciler calls `client.beta.organization.spend_limits.set` for every entry on every run and has no separate create and update branches.

**Decision 2: keep defaults out of the file.** Limits for a seat tier, a group or the whole organization live in claude.ai settings. The `POST` endpoint has no way to set them, and `DELETE /v1/organizations/spend_limits/{spend_limit_id}` does not delete them. The file schema therefore allows user entries only. When an entry is removed, the reconciler deletes that override by its spend limit ID, and the member drops back to any default they inherit.

**Decision 3: never label a member from a configured row alone.** The drift report follows each `spend_limit_id` field it encounters by fetching the single configured row behind it:

```python
import anthropic

client = anthropic.Anthropic()
row = client.beta.organization.spend_limits.retrieve("spl_01AbCdEfGhIjKlMnOpQrSt")
print(row.id, row.amount or "no numeric limit")
```

This maps to `GET /v1/organizations/spend_limits/{spend_limit_id}`. A null `amount` here establishes only that no number is set on that row. Whether the member is unlimited or restricted to the plan's included usage is read from their row in `GET /v1/organizations/spend_limits/effective`.

**Consequences.** Reruns are safe for overrides, while changes to defaults remain a task in claude.ai settings.